The 2x device pixel ratio of macOS Retina displays means that a screenshot has twice the resolution of the logical screen coordinates. An integration with the Claude API computer use tool has two ways to correct for it. It can downscale each screenshot by 2x before sending it, so that image pixels match logical coordinates. Alternatively it can leave that step out and halve the coordinates that Claude returns before issuing the click. The two options are alternatives, and one is enough.